**My history merger triggers "thinking blocks may only be in `assistant` messages"**

*Hi all! I wrote a helper that squashes a Claude API conversation into fewer messages. Somewhere it moves content across roles, and now I get this. What's the rule I'm breaking?*

```text
messages.{i}.content: thinking blocks may only be in `assistant` messages
```

A thinking block, which holds Claude's reasoning, has ended up inside a `user` message, and the API rejects that with a 400 `invalid_request_error`. Move the block back to the assistant message that it came from.

While you fix the helper, have it leave assistant turns alone entirely. Editing, reordering, or dropping thinking blocks raises a separate error, so each assistant turn should go back exactly as the API returned it.